During code review of a TypeScript project that calls the Claude API, a hand-written interface mirroring a message or a tool is something to flag. Equivalent interfaces should not be redefined, because the SDK already has types for the API's data structures. The fix is to delete the local definition and annotate with the matching built-in type, such as `Anthropic.Tool`, `Anthropic.Message` or `Anthropic.MessageParam`.

```typescript
// Avoid: interface ChatTurn { role: string; content: string }

// Use the SDK type:
const messages: Anthropic.MessageParam[] = [];
```